**Our plugin report from the Claude API has a `distinct_user_count`. I assumed that means people who actually ran the plugin, and that a week's number is the seven days added up. Right?**

Both assumptions are off. In a row from Get Plugin Usage (`/v1/organizations/analytics/plugins`), `distinct_user_count` counts distinct users with any recorded install or invocation activity for the plugin on the requested day. A member who installed it and never invoked it is included.

In date-range mode, which you select with `starting_date` and optionally `ending_date`, the value is recomputed as an exact distinct count over the whole window. Per-day values are never summed, so someone who was active on three days of the week counts once.